**I write Go all day and would rather build the Claude API's `ant` command-line tool from source. Is that supported, and what should I watch for?**

Yes, `go install` builds the `ant` CLI from source, provided you have Go 1.26.11 or later:

```bash
go install github.com/anthropics/anthropic-cli/v2/cmd/ant@latest
```

Note the `v2` segment in the module path. After the install, check where the binary went. Go puts it in `$(go env GOPATH)/bin`, and that directory needs to be on your `PATH`. If it isn't there yet, add it:

```bash
export PATH="$PATH:$(go env GOPATH)/bin"
```

Skip that last command when the directory is already part of your `PATH`.